`autoInstallIdeExtension` has an entry in the Claude Code `/config` command, labeled **Auto-install IDE extension**. The entry shows up when you run Claude Code inside a VS Code or JetBrains terminal. The key itself lets `/ide` install the Claude Code IDE extension when you run that command from an external terminal, defaults to `true`, and is saved in `~/.claude.json`.